**Where do I submit the Enterprise Frontier Safeguards application on Claude Platform?**

Submit it in the Verification Portal, Anthropic's site for applying to programs. On Claude Platform, the steps for Enterprise Frontier Safeguards (EFS, in beta) are:

1. Go to https://portal.anthropic.com/programs/efs-application and sign in using your Console account. If you need to create an account, choose **Company or organization**.
2. Select the organization that is applying.
3. Click **Start application**, then work through the prompts.

You need the Organization Admin role in the applying organization, and an individual account can't apply. These steps are specific to Claude Platform. On Claude Platform on AWS and Claude Models on Google Cloud (Anthropic managed), portal sign-in goes through the Console instead.